**Writing a mock for my test suite: what exact error does a full-HD image trigger when Claude resizing is disallowed?**

Take a 1920×1080 embedded base64 image, placed as the first content block of the first message, with `"transformations": { "oversized_image": "error" }` on the block. A Claude model on the standard resolution tier answers the Messages request with a 400 `invalid_request_error` and this message:

```text
messages.0.content.0: image dimensions 1920x1080 exceed the maximum image size of a model named on this request and would be downsized to 1456x819; scale the image to at most 1456x819 or set the image's oversized_image setting to "downsize"
```

The text gives the image's position, its dimensions and the largest size that fits. Make the mock tier-aware: 1920×1080 is within the limits of the high-resolution tier, so a request naming only such a model doesn't produce this rejection.